**Examples and uncertainty flags for better drafts in Claude Cowork**

Adding an example and asking for uncertainty flags are two practices that improve a briefing draft from Claude Cowork. For the first, the user drops an example they like into the working folder, and Claude matches its structure and voice. For the second, the user adds "flag anything you're not confident about" to the prompt, which shows where to look first when reviewing the draft.